**Reference: running the tool runner to the end in each SDK**

The tool runner is a beta feature of Anthropic's SDKs for the Claude API that carries out Claude's tool calls and returns their results automatically. When an application only cares about the outcome, most SDKs offer a way to run the whole exchange in one expression. The table covers five of them.

| SDK | Create the runner with | Finish with | You receive |
|---|---|---|---|
| TypeScript | `client.beta.messages.toolRunner({...})` | `await runner` | Final message |
| C# | `client.Beta.Messages.ToolRunner(...)` | `await runner.RunUntilDoneAsync()` | Final message |
| Go | `client.Beta.Messages.NewToolRunner(...)` | `runner.RunToCompletion(ctx)` | Final message and an error |
| PHP | `$client->beta->messages->toolRunner(...)` | `$runner->runUntilDone()` | Final message |
| Ruby | `client.beta.messages.tool_runner(...)` | `runner.run_until_finished` | All messages |

The tools go in a different place depending on the language. TypeScript puts `tools` in the same object as `model`, `max_tokens` and `messages`. PHP passes `tools:` as a named argument beside `maxTokens:`, `messages:` and `model:`. In C#, the tool list sits outside `MessageCreateParams` as the second argument. Go leads with a `[]anthropic.BetaTool` slice and then supplies `anthropic.BetaToolRunnerParams`, whose `BetaMessageNewParams` field holds the request.

TypeScript differs from the others in needing no finishing method, since the runner object is what you await. Ruby is the one row whose call returns the full set of messages, so code written for a single final message needs adjusting there.